**Briefing: the run1-toml folder in the Claude Code Migration Kit**

The Claude Code Migration Kit is a starter kit of prompts, templates and scripts for running large-scale language migrations with Claude Code. Anthropic publishes it in the GitHub repository anthropics/code-migration-kit-with-claude-code as a companion to the blog post "How Anthropic runs large-scale code migrations with Claude Code". It is reference code that is not actively maintained, and its issues and PRs are not monitored.

**What the folder holds.** `examples/run1-toml` contains run artifacts preserved from the kit's first dogfood run, meaning the first time the kit was tried out on a migration by its own side. The folder's README states that these artifacts are not runnable demos, so they are a record of a past run and should be read as one.

**What was migrated.** The subject of that run was toml 0.10.2, a package distributed on PyPI under the MIT license and written by uiri and contributors. The package was analyzed but never vendored, which means that its code was never copied into the kit's repository.

**Where the evidence is.** The receipts behind the artifacts, that is, the supporting record for them, are kept in `RUN-NOTES.md`. The folder's README links to that file as `../../RUN-NOTES.md`, two levels up from `examples/run1-toml`, which places it at the root of the repository.